**Completing an interrupted revocation (Claude Platform OAuth, beta)**

A revocation call can stop partway, and the connections it already ended are not restored. Completing it takes another attempt after backing off, with unchanged parameters but a freshly issued client assertion JWT from your identity provider. Expect the successful reply to be incomplete as a record: `revoked_connection_ids` omits the connections ended by the first attempt. The status by which the revocation endpoint reports this unfinished state is HTTP `503`.